**Public-service connectors in Claude's legal release**

Anthropic's "Claude for the legal industry" release added MCP connectors, which link Claude to outside software and records. Four were grouped under public service: BoardWise, Courtroom5, Descrybe and Free Law Project. Free and low-cost tools from these four organizations are available to Claude users through the connectors.

Two of the four serve people who are dealing with a legal matter of their own. BoardWise guides licensed professionals who face a state board matter. It helps them understand deadlines, navigate their situation, and draft structured response letters tailored to their jurisdiction. Courtroom5 addresses the roughly 80% of civil litigants who appear in court without an attorney. It offers jurisdiction-aware case intake, deadline calculation, and next-step guidance across all 50 states. Sonja Ebron, CEO and co-founder of Courtroom5, described the need this way: "Most people don't know they have legal rights until it's too late to use them. Claude can now meet them where they are — in the moment they're scared and searching for answers."

The other two supply legal materials and ways to check them. Descrybe gives Claude research tools for working with primary law: it can search cases by concept or citation, check treatment status, find citing authorities, and verify quoted language. The Free Law Project connector opens CourtListener to Claude, with its millions of US court opinions, PACER dockets, judge profiles, oral arguments, and citation data.